A truncated preview followed by a file path is what the model gets in Claude Managed Agents (beta) after, say, a `grep` search returns an enormous result. The full text has been saved automatically as a file in the sandbox, and the model can read all of it from that path. The trigger is a tool output longer than 100,000 characters, which is about 25,000 tokens.